Half a day was all that passed between a model's release and Descript's understanding of its strengths and weaknesses, a record for the company at the time, and the model was Claude Opus 4.6. Measurement was the team's next concern. At the time of the claude.com case study, Descript was moving past evaluations of single queries toward multi-turn success metrics, meant to show how its editing agent Underlord does over a whole collaborative session.